**Limiting your own Azure key to part of a Claude deployment**

Applying an Azure Key Vault key to a single workspace is how things work on Claude Platform, where the key is attached workspace by workspace. Claude Enterprise offers no narrower target than the full organization, and it stops at a single key. An administrator planning the rollout should settle which product is involved before starting, because neither attachment can be reversed. The feature with these two scopes is CMEK, customer-managed encryption keys.